Every student in a high school history class hands in one AI-assisted essay on the due date. Their teacher sees a single finished version and cannot tell who improved along the way or who submitted a first attempt.

Claude Academy's Teaching AI Fluency course addresses this through iteration, a principle taught in the lesson "Designing assignments for AI Fluency." Iteration in assignment design means building in opportunities for refinement that showcase a student's growth. A one-shot submission offers no such opportunity, so the fix lies in the structure of the assignment itself. The history teacher could, for example, collect an early version of the essay, give students a chance to refine it, and then collect the revision, so that the change between the two is visible. Iteration sits alongside the lesson's other two principles, authenticity and pedagogical transparency.